**Q: How does the customer-inquiry-intake skill in Claude for Manufacturing learn what our plant can do and what past jobs cost?**

The skill has Claude begin by finding the plant setup. From the task's own folder, never using `cd` into the plugin, Claude runs:

```
python3 -I <this skill's folder>/../../shared/scripts/plant_setup.py find
```

Claude does the `setup_page_first` step, then reads the profile at `profile_path` and any rate at `rates_path`.

The plant capability profile, captured during `onboarding`, and the plant constraint set both come from `## Plant context`. Actual cost on comparable prior jobs comes from the `production_work_orders` actual-cost columns in the dataset, whether from NetSuite, Infor M3, or any ERP that `custom-connector` mapped.